Sandboxed `git` commands in Claude Code can see your git identity and settings but can't read `~/.git-credentials` or `$XDG_CONFIG_HOME/git/credentials` while the read block is active. Claude Code makes this possible by re-opening `~/.gitconfig`, three files in `$XDG_CONFIG_HOME/git` (`config`, `ignore`, and `attributes`), and whatever your global git configuration points to with `core.excludesFile`, `core.attributesFile`, `[include]`, or `[includeIf]`. That git folder defaults to `~/.config/git`. The block comes from setting `permissions.blockReadsOutsideWorkingDirectories` to `true` with sandboxing on, in Claude Code v2.1.257 or later.